Two checks come ahead of any certificate work when you plan to make the certificates yourself for a Claude Enterprise MCP tunnel on Kubernetes. Ask whether an Owner already created a setup token, the token that the setup component uses to add a certificate authority (CA) through the tunnel certificate API (in beta). If so, revoke that token, then look over the CAs on the tunnel. Only after that do you create or reuse certificates. This ordering holds for both options that count as your own certificates: "Your own CA" and "Your own server certificate".